A marketing-analytics team adds a new internal MCP server to its tunnel every few weeks. They issue certificates from their own PKI, and each addition means reissuing one with another hostname in it.

A wildcard name removes that chore. With MCP tunnels on Claude Platform (research preview), the server certificate presented by the tunnel proxy must have a Subject Alternative Name (SAN) that includes a DNS name matching `<route>.<tunnel-domain>`. The tunnel domain is the base domain assigned to the tunnel, and the route is a subdomain such as `reports`. A certificate naming only `reports.<tunnel-domain>` matches that single route.

The wildcard `*.<tunnel-domain>` covers all routes, so the team can put it in the SAN once and add servers later without changing names in the certificate. The setup component makes the same choice, generating its server certificate with a wildcard SAN.